Hector, who trains staff at a property management firm, is writing a one-page handout for leasing agents who will start delegating research and paperwork to Claude. He wants a few habits that lower the chance of malicious content hijacking a task.

That threat is prompt injection, and in Claude Cowork its risk is non-zero despite safety measures such as model training and content classifiers. Four practices are recommended for Cowork users, and they fit on Hector's handout:

- Avoid granting access to files with sensitive information.
- Monitor Claude for suspicious actions.
- Limit browser and web access to trusted sources.
- Report suspicious behavior immediately.

An agent who asks Cowork to compare local listings would share only the folder the task needs, leave sensitive files out, keep browsing to sites the firm trusts, and report anything odd as soon as it happens.